`api_keys` does not normally change with the organization you query on `GET /v1/compliance/organizations/{org_uuid}/settings`, the effective organization settings endpoint of Anthropic's Compliance API. The array enumerates every Compliance Access Key configured for the parent organization, so each linked organization yields the same list. There is one exception: a key for one organization lists only that organization's keys.